**Q: I'm writing error handling around skill lookups on the Claude API. Which failures should I plan for?**

The Get Skill endpoint (`GET /v1/skills/{skill_id}`) lists two error codes:

- `claude_code_key_creator_not_member`, with HTTP status 400
- `organization_on_hold`, with HTTP status 400

Since they share status 400, the status alone won't tell you which one occurred; read `error.details.error_code` in the response body for that. These two are not the complete set of possible failures. Any method of the Claude API, Get Skill included, can also return the general HTTP errors, so keep a fallback branch for responses that match neither code.